**Stale branches and the `clean_gone` command**

A git branch can be deleted on the remote while a copy of it still exists in a local repository. Such a branch is marked as [gone]. The commit-commands plugin, published in the GitHub repository anthropics/claude-plugins-official, includes a command for removing these leftovers. It is named `clean_gone` and is defined in the file `plugins/commit-commands/commands/clean_gone.md`. The command cleans up all [gone] branches and also removes the worktrees associated with them.

The file is a set of instructions to Claude, organized as three steps that run in a fixed order. The first two only produce listings. Claude begins by listing the branches to see which have [gone] status:

```bash
git branch -v
```

It then lists the worktrees to identify those that need to be removed:

```bash
git worktree list
```

The third step is a bash loop that does the removal: it takes away the worktrees and deletes the [gone] branches.

One detail in the first listing explains why the command looks at worktrees at all. The command notes that a branch shown with a '+' prefix in the `git branch -v` output has an associated worktree, and that this worktree must be removed before the branch is deleted.

After the commands have run, Claude is told to give feedback on which worktrees and which branches were removed. The instructions also cover the empty case. When no branch is marked as [gone], Claude reports that no cleanup was needed.